**Our dependency bot wants to bump `anthropic-java` but leave the add-on artifact where it is. Fine to merge?**

Hold the merge until both move together. In the Anthropic Java SDK, an add-on and the core `anthropic-java` artifact must use the same version. An add-on here means a separately shipped artifact: either a cloud platform integration or the client-side MCP helpers. A correctly paired Gradle setup at version 3.27.0, using the MCP helpers as the add-on, looks like this:

```kotlin
implementation("com.anthropic:anthropic-java:3.27.0")
implementation("com.anthropic:anthropic-java-mcp:3.27.0")
```

Don't sidestep the mismatch by deleting the first line, either. An add-on is installed alongside `anthropic-java`, not in place of it, because `anthropic-java` is the artifact that provides `AnthropicOkHttpClient`. Whenever you change one version number, change the other to match.